**Requesting a user profile enrollment link through Google Cloud**

A caller on Google Cloud (Anthropic managed) who wants an enrollment link for a user profile's end customer keeps the body `{"action": {"type": "enroll_end_user"}}` and the header `anthropic-version: 2026-10-21` used on the Claude API, but sends the request to a URL that includes the Google Cloud project:

```
https://claude.googleapis.com/v1/projects/$ANTHROPIC_GOOGLE_CLOUD_PROJECT/locations/global/claudeOrganization/invoke/v1/user_profiles/$USER_PROFILE_ID/action_urls
```

That address is the Google Cloud form of Create Action URL, an endpoint of the beta user profiles API.